**Cheap sanity check before a full eval pass**

*Asked:* First eval, small budget. Is there a quick way to find out whether my Claude API harness is wired correctly before I pay for the complete run?

*Answered:* Push two inputs with known outcomes through the whole pipeline first.

- **Oracle (known-good):** the reference answers themselves, or a variant that should score near 100%.
- **Null baseline (known-bad):** empty output, a constant answer, or the majority class.

The oracle should pass and the null baseline should fail. Send both through the entire pipeline so that all of the wiring gets exercised. The pair of runs takes minutes and catches most wiring bugs before they cost you a full pass.